**Support reply: "We stayed under 600 requests a minute and were still throttled"**

*Customer report:* "Our scheduler starts about 450 Claude Managed Agents sessions in the first minute of every hour. We understood the limit to be 600 requests per minute, yet many calls come back with 429."

*Reply:*

The 600 figure is real, but it belongs to a different group of calls. Managed Agents (beta) splits requests on Agents, Sessions and Vaults into two groups, each measured in requests per minute (RPM) for the whole organization:

- Create operations get 300 RPM.
- Every other operation on those resources, such as retrieving or listing, gets 600 RPM.

Starting a session is a create, so 450 in one minute is 150 over the cap. Spreading the burst across two minutes brings it to 225 per minute, provided other services in your organization aren't creating many agents, sessions or vaults at the same moment.

Each rejected call returns status `429` with the error type `rate_limit_error`. Its `retry-after` header states how long to wait, counted in seconds. The Anthropic SDK reads the header and retries without any code from you. If your scheduler makes raw HTTP requests, it has to pause for that many seconds itself before resending.

Please also check a second ceiling before the change ships. The RPM limits on Managed Agents endpoints are separate from the Messages API token limits, but that separation covers the endpoint calls only. Once those sessions are running, their model inference consumes your organization's standard ITPM and OTPM allowance (input and output tokens per minute). A schedule that satisfies the 300 RPM cap can still be constrained by tokens.